A bid coordinator opens a file that a colleague downloaded from a customer's supplier website last week, and he starts counting his response time from today. The customer-inquiry-intake skill in Anthropic's Claude for Manufacturing plugin warns against that assumption.

Such a file is a customer portal export, one of the ways a request for quotation (RFQ) arrives. Its field names are the portal's and their order may be unfamiliar, and the skill tells Claude to extract them into the intake form anyway. Portal exports also carry a generation timestamp, which Claude is told to note for two reasons. An export pulled a week ago may no longer match what the portal says today. The response deadline is also usually counted from the portal's date rather than the day the file arrived, so the coordinator may have less time than he thought.